# Worked example: a GitHub chat app, with and without MCP

A developer is building a chat interface where users ask Claude about their GitHub data. A typical question is "What open pull requests are there across all my repositories?" The app can be built by hand or with the Model Context Protocol (MCP).

## Building it by hand

Without MCP, the developer creates a tool for every GitHub operation that the app should support. Retrieving repositories calls for a tool such as `get_repos`, and searching issues calls for one such as `search_issues`. Every tool has two pieces, a schema and a function, and both live on the developer's server.

The count grows quickly because GitHub is very large. It covers repositories, pull requests, issues, projects, and much more. A complete integration means authoring a great many tool schemas and functions, and the developer has to write, test, and maintain all of that code.

## Building it with MCP

With MCP, the developer connects to a GitHub MCP Server that already has these tools implemented. The `get_repos` tool still exists and still has a schema and a function, but it now sits inside the MCP Server, and it calls GitHub from there. The app gains the GitHub functionality without the developer writing the integration code.

## What moved

| Responsibility | By hand | With MCP |
|---|---|---|
| Tool definitions | Developer's server | GitHub MCP Server |
| Tool execution | Developer's server | GitHub MCP Server |

MCP shifts both burdens, defining tools and executing them, onto a dedicated MCP Server, so the developer does not build each tool function personally.